**Reference card: workspace member calls in the Anthropic Python SDK**

A workspace member is a person in a Claude Platform organization who has been given a role in one workspace. The Admin API changes membership through three methods on `client.organization.workspaces.members`, and their argument order differs.

| Method | Positional argument | Keyword arguments | Fields to read back |
|---|---|---|---|
| `add` | workspace ID (`wrkspc_...`) | `user_id`, `workspace_role` | `user_id`, `workspace_role` |
| `update` | user ID (`user_...`) | `workspace_id`, `workspace_role` | `user_id`, `workspace_role` |
| `remove` | user ID (`user_...`) | `workspace_id` | `user_id` |

Role values include `workspace_developer` and `workspace_admin`.

```python
import anthropic

client = anthropic.Anthropic()

member = client.organization.workspaces.members.add(
    "wrkspc_01JwQvzr7rXLA5AGx3HKfFUJ",
    user_id="user_01WxYzAbCdEfGhJkMnPqRsTu",
    workspace_role="workspace_developer",
)
print(member.user_id, member.workspace_role)
```

**Environment variables.** To authenticate with an `org:admin`-scoped access token, place it in `ANTHROPIC_AUTH_TOKEN` and unset `ANTHROPIC_API_KEY` beforehand. If both variables hold values, the SDK sends the API key and the token goes unused. The `ant` CLI makes the same choice.

**The parent namespace in each SDK.** Python reaches workspace creation, listing and archiving at `client.organization.workspaces`, with calls such as `.create(name="Production")`, using an Admin API key in `ANTHROPIC_API_KEY`. Other languages spell the path this way:

- Go and C#: `client.Organization.Workspaces`
- Java and Rust: `client.organization().workspaces()`
- PHP: `$client->organization->workspaces`

**Where members aren't assigned.** The default workspace keeps no member list, since access follows each person's organization role. On Claude Platform on AWS and Claude Models on Google Cloud (Anthropic managed), the cloud provider's IAM controls who can call the API in a workspace, and you assign neither members nor workspace roles.